**Why does my request with temperature=1 fail after switching from Claude Opus 4.6 to Claude Opus 5.6? I thought the default value was always safe to send.**

That assumption doesn't hold on Claude Opus 5.6. A Messages API request that includes any of the sampling parameters, meaning `temperature`, `top_p`, or `top_k`, can come back with a 400 error, and setting one to its default value doesn't protect you. If your code was written for Claude Opus 4.6, Claude Opus 4.5, or Claude Opus 4.1, leave all three fields out of the request rather than resetting them. To shape how the model behaves, describe what you want in the prompt.